**Q: What happens in lead-triage when every lead ends up with nearly the same score?**

A: The skill switches to what it calls the flat-score path. After scoring, the lead-triage skill in Anthropic's small-business plugin has Claude check whether the scores actually separated. If the highest and lowest composite scores differ by less than 10 points, the skill concludes that the CRM has no signal to rank on. Claude is then told not to present the order as a ranking, to say plainly that the signals are empty, and to order the leads by CRM facts instead. The skill states its reason directly: "A false ranking sends the owner to call the wrong person."